A podcast producer named Adaeze wants a program on her Linux server to sit in on interview calls and receive the sound of everyone talking. Her contractor's bot joins successfully, yet no sound data comes through.

In the Zoom Video SDK for Linux, raw audio capture begins with a subscription. The Zoom plugin's Linux guide in anthropics/knowledge-work-plugins says to get the audio helper from the SDK object and call `subscribe()` inside the `onSessionJoin` or `onUserAudioStatusChanged` callback:

```cpp
IZoomVideoSDKAudioHelper* audioHelper = video_sdk_obj->getAudioHelper();
audioHelper->subscribe();
```

Audio then arrives in callbacks such as this one, which carries the mixed audio of all participants:

```cpp
virtual void onMixedAudioRawDataReceived(AudioRawData* data_) override {
    char* buffer = data_->GetBuffer();       // PCM 16-bit
}
```

The contractor should check that `subscribe()` is called in one of those two callbacks, because it is the call that sets up raw data callbacks.